A travel booking agent launches slow fare searches and sometimes needs to pause until one returns. The developer planned to add the tool for pausing only on the turn where a search begins, but that request is rejected with a 400.

The conversation runs on a message thread, a Messages API beta that stores the conversation on the server and needs the `message-threads-2026-08-12` header on every request. Threads have two request shapes. The create request, with `"thread": {"type": "create"}`, carries the full `messages`, `system` and `tools`. A continue request, with `"thread": {"type": "continue", "previous_message_id": "<previous response id>"}`, carries only new messages; sending `tools` or `system` there, even as `null`, is a 400.

The pausing tool is the wait tool used with async tools. Since a continue request can't send `tools`, declare the wait tool on the create request, before any search has started.